`archived_at` is a read-only String attribute of `anthropic_beta_memory_store`, the Anthropic Terraform provider's resource for a named container of agent memories. It gives the time at which the memory store was archived, in RFC 3339 format. For a store that hasn't been archived, the value is `null`. Archiving a memory store can't be undone.